A volunteer at a community radio station estimates that summarizing listener emails and drafting program guides with the Claude API will cost about $150 USD a month. She is on the Free plan and wonders whether any Claude subscription would pay for it.

Three plans include monthly Claude API credits. Claude Max gives $100 USD a month, Claude Ultra gives $200 USD, and a Claude Team plan gives one pooled amount, based on its seats, of up to $500 USD. Free, Pro, and Enterprise plans include no subscriber API credits, so moving up to Pro would not fund the project.

Against her estimate, Max's credit falls $50 USD short each month and Ultra's covers the full amount. Whichever eligible plan she picks, she claims the credits by linking a Claude Console organization on claude.ai, which new subscribers can do after 7 days on the plan.